A junior engineer has a ranked table of enclosure designs with a clear leader, and he wonders why any further work is needed when the top total is already known.

The trade-study-report skill in the Claude for Manufacturing plugin takes the position that the total alone is not enough. It describes the sensitivity analysis, in which the criterion weights are varied to see whether the winner changes, as "the most valuable part of the skill and the part most often skipped." The reasoning is that weights are subjective. In the skill's own illustration, somebody decided that cost was 30% and weight was 25%. A recommendation with no sensitivity check hides how much that choice mattered. For this reason the skill tells Claude to run the analysis on every trade study.